**I turned off browser sign-in for Claude Code, so everyone's saved credentials are gone now, right?**

No. Turning off **Allow Claude Code to sign in with the browser instead of the Entra broker** brings back the switch-off behavior the next time each developer starts Claude Code; with a gateway or Amazon Bedrock proxy, for example, Claude Code can't use it again. The change revokes nothing, though, and the stored sign-in remains on the computer. Each developer deletes it by running this in their terminal:

```
claude auth logout
```

Invalidating stored refresh tokens is a separate step: revoke the developers' sessions in Microsoft Entra.